Scoping an AWS KMS customer-managed encryption key to one Anthropic Workspace's encryption compartment, for a key not bound to a user profile, requires putting the compartment's identifier in the key-policy condition. Keys on GCP and Azure need no such step, because Anthropic enforces the binding there on its own. The identifier is available in Terraform as the read-only `compartment_id` attribute of the Anthropic Terraform provider's `anthropic_workspace` resource.